**Code review: final result merged into a first running result**

*Context:* a coding agent on the Claude Messages API uses async tools, so its `run_tests` call gets an immediate `"running"` result and a final result later. Claude answered the first running result of job 12 with an empty response, which the agent left out of `messages`. The job then finished, and the patch under review produces this last message:

```json
{
  "role": "user",
  "content": [
    { "type": "tool_result", "tool_use_id": "toolu_01", "content": "Job 12 is still running. Job 12: 227 passed, 1 failed: test_login" }
  ]
}
```

**What is right.** The patch edits the existing `user` message, which is still the last entry because the empty response was dropped. It also keeps a single block for `toolu_01`, as required: a message can't carry two results for one call.

**What to change.** The API will accept this combined block, so no error will reveal the problem. The leftover words "is still running" can lead Claude to call the `wait` tool and not report the failed test. Send the final result alone, with the job ID kept:

```json
{
  "role": "user",
  "content": [
    { "type": "tool_result", "tool_use_id": "toolu_01", "content": "Job 12: 227 passed, 1 failed: test_login" }
  ]
}
```

**Don't generalize this fix.** When the block in the message is a progress update, meaning a later running result with output, merging is the correct behavior. Combine the two outputs and use the newer `status`, or the update's output disappears. A phrase like "so far" is harmless there, since the API informs Claude of a late result's `status`.